Quick write is the beta feature in Claude Desktop that types what a user dictates into other apps, at the cursor. Its availability has a condition on computers that have a Claude device policy: on such a machine, quick write stays off until an admin turns it on. The Claude changelog stated this condition in its December 17, 2026 entry.